**Worked Example: A Subpoena Arrives**

Suppose a company that uses the litigation-legal plugin from Anthropic's anthropics/claude-for-legal repository is served with a third-party subpoena. The plugin keeps incoming legal correspondence in `inbound/`, with one folder per item. This example borrows an illustrative folder name from that folder's README, `inbound/subpoena-smith-v-us-2026-04/`.

The original document sits in the folder as `incoming.pdf`. An .eml file, a .docx file, or a link or pointer to the original would also fit the layout. Counsel triages the subpoena with this command:

```
/litigation-legal:subpoena-triage [path]
```

Two outputs result: a `triage.md` and an objections memo. The `triage.md` file is the analysis, addressing scope, merit, options and a recommendation. If the company responds, the drafted response is `response-v1.docx`, and later iterations become v2 and v3. All of these are drafts for attorney review.

As part of triage, the plugin cross-checks `matters/_log.yaml`, the log of tracked matters, looking for the same counterparty or an overlapping subject. The subpoena can then take one of three paths.

1. A related matter exists. The triage flags it and offers to add the subpoena as a related_matter entry. The link is made through the `related_matters` field in `_log.yaml`, and the file stays in `inbound/`.
2. The subpoena should be tracked as a matter in its own right. The triage hands off to `/matter-intake` with fields pre-populated, and the new `matter.md` cross-links back to `inbound/subpoena-smith-v-us-2026-04/`.
3. The subpoena is handled and closed without needing a matter. It remains in `inbound/` as a record.